A product manager at a legal technology startup argues that an AI drafting feature is ready because it gets nine answers out of ten right. A patent attorney on the advisory board disagrees and looks for someone in the field who has said why.

She finds it in Anthropic's case study on Solve Intelligence, which builds patent AI on Claude. Angel Wang, the company's Partnerships Lead, put the bar this way: "Patent work is not an area where 80% or even 90% is good enough. It has to be legally accurate, otherwise trust erodes." The case study notes that by 2023 language models could read long technical documents and draft claim language. Whether attorneys could rely on that output was harder, because the standard is unusually high and partly a matter of professional judgment.